Kwame's overnight job submits thousands of product descriptions through Message Batches. In the morning, most succeeded, but every request marked to be charged to a client came back `errored`.

Those requests carried the beta Messages API's `billing_policy` field with `"bill_to": "user_profile"`, which asks to bill the customer behind a user profile. Message Batches does not currently support that. A batch request that sets it gets an `errored` result with an `invalid_request_error`. Nobody is billed for that request, and the batch's other requests run as usual, which explains the partial success.

To fix the job, Kwame omits `billing_policy` from batch requests or sends the default, which bills his own organization:

```json
"billing_policy": {"type": "billing_policy", "bill_to": "self"}
```